Error logs for a school-cafeteria menu planner show a run of HTTP `409` responses from its agent's saved notes. The code catches every `409` in the same branch and retries, which fixes nothing, because the status covers two unrelated problems.

The memories API in Claude Managed Agents (beta, header `agent-memory-2026-07-22`) stores text documents called memories, and it distinguishes its two conflicts by error name:

- `memory_path_conflict_error` comes from a create. The requested `path` is already in use, and `conflicting_memory_id` identifies the memory there.
- `memory_precondition_failed_error` comes from an update that carried `precondition: {"type": "content_sha256", "content_sha256": ...}` whose hash did not match.

The menu planner should branch on that name. After a path conflict, it can choose another `path` or update the existing memory by ID. After a failed precondition, it can read the memory again and redo the edit against the current text.